Does your company have any product in which outsiders prompt Claude and get open-ended responses? If so, it has a promptable offering, and asking the account team or Anthropic support for terms-free access is not an option. To use supported Covered Models (models requiring data retention) under Legacy zero data retention in a customer-facing product, it takes the other route and passes the access only to eligible customers. Companies with no promptable offering may pick either. Decide before Finish setup of the Enterprise Frontier Safeguards (beta) application; the route open to both is the separate terms, offered in the Verification Portal after approval for **Customer use** organizations.